**I was installing from the `/plugin` panel in Claude Code and got `Can't install "<name>": dependency "<dep>" is blocked by your organization's policy`. My colleague's error was worded differently. Is mine a separate bug I can fix myself?**

It's another form of the same organization policy block. When you install from `/plugin`, the interactive plugin panel inside a Claude Code session, the refusal can be worded in forms such as these:

```text
Plugin "<name>" is blocked by your organization's policy and can't be installed
Can't install "<name>": dependency "<dep>" is blocked by your organization's policy
```

Your version says that the blocked item is a dependency the plugin needs. The cause is in managed settings, which your administrator controls, so take the exact message to them and ask about it.